**Q: What headings does a write-spec PRD have?**

Eight. The write-spec skill in the product-management plugin of Anthropic's anthropics/knowledge-work-plugins repository structures its product requirements document (PRD) in this order:

1. Problem Statement
2. Goals
3. Non-Goals
4. User Stories
5. Requirements
6. Success Metrics
7. Open Questions
8. Timeline Considerations

The document opens with the user problem and who is affected, moves through what is in and out of scope and what must be built, and ends with how success is measured, what remains unresolved, and the deadlines, dependencies and phasing.